**Fewer approval cards for connector write tools**

Most write tools of Claude Desktop's built-in connectors stopped showing an approval card under Auto in the Claude tab as of December 17, 2026. Version 19.39161.1 handed that decision to Auto's safety check on third-party deployments, for scheduled tasks as well. Sending a message or changing an event through a Microsoft 365 tool continued to require the person's answer. For any other tool that should keep its card, the administrator assigned it the value `ask` in `toolPolicy`.